Claude Code v2.1.232 is the minimum version a Claude apps gateway server must run before three Claude Desktop keys can go in a policy's `desktop` block in `gateway.yaml`. One adds disabled tools (`disabledBuiltinTools`), and one replaces the egress allowlist (`coworkEgressAllowedHosts`). The third is Claude Desktop's own `managedMcpServers` setting, whose value must be written as an array, not as an object.